A research lab's connector receives datasets from Claude. To confirm that a file arrived intact, the developer saves the hash from Claude's request as metadata and later compares the request against that metadata. It always matches.

That comparison verifies nothing, since both values came from the client. In Claude's file transfers, built on the experimental MCP extension `io.modelcontextprotocol/files`, the file argument can include `digest`, the SHA-256 of the bytes in base64url with no padding. An MCP server relies on it only after verifying it, and there are two valid ways: hash the bytes itself, or compare a SHA-256 that its storage computed. A value from the client or a weaker hash doesn't verify the file.

The developer hashes the staged dataset on the second call. Because his schema requires `digest`, a mismatch returns `isError: true` and the tool doesn't run. Breaking changes are expected.